A team behind a document-search product calls Claude through a cloud provider and wants its clients to be able to ask Anthropic for no storage of their data. An admin has the Verification Portal open and is about to accept an agreement, while a developer hunts for customer-invite tools on the cloud side.

Both should pause. When a vendor on a cloud platform offers end customer applications for zero data retention (ZDR), it contacts its account team before accepting the **Platform Zero Data Retention terms**, because the account team might need to set up access first.

The developer is also looking in the wrong place. User profiles (one per end customer) and enrollment links (which end customers use to apply) are still created from an organization on the Claude API. That organization must be set to **Customer use** in the portal and be without HIPAA readiness.